**So far I've only used Claude to write text. What's the right mental model once tools enter the picture in the Claude API?**

Think of a contract between your application and the model. Your side specifies which operations are available and what shape their inputs and outputs take. Claude's side determines when and how to call them. Under that contract, Claude behaves less like a text generator and more like a function that your application calls.

Claude never runs anything on its own. When it wants an operation performed, such as looking up an order, it emits a structured request. Your code carries out the operation (or Anthropic's servers do, for server-executed tools), and the result flows back into the conversation.